**Q: The Connectors area of our OAuth app's Settings tab in the Claude Console doesn't offer a Test sign-in button. What could be hiding it?**

For connector sign-up with Claude (beta), a connector can be missing there, or lack its test button, for several reasons. Start with roles: one Claude account needs both the Console Admin role and a claude.ai role that manages the listing. On a Team or Enterprise plan, that means an Owner or Primary owner. Then check the listing: it must be published, be **Verified**, and have no more than one server address. Its **Authentication requirement** must be **Always required**. Finally, a connector that displays a form in Claude before it connects has the same problem.